The Opus checkpoint, a system prompt addition that makes Opus executors consult the beta advisor tool's stronger model more often, produced mixed results in Anthropic's testing. A close variant raised pass rates by roughly 7 to 10 percentage points on tasks where Opus had been under-calling. It also caused over-calling on tasks whose first action needs no planning, leaving the net effect roughly flat on a mixed workload. The results are reported for Opus without a specific version.